"What happens if I ask for something it doesn't already know about?" a developer advocate asks before letting Claude help with her company's Mintlify docs. She understands that the help rests on reference material packaged in advance, and she wants to know whether there is a fallback when that material runs short.

The Mintlify plugin, from the Claude plugin marketplace, has one. Its built-in knowledge is reference material on Mintlify components, navigation patterns and configuration settings. Alongside it, the plugin includes a live documentation lookup that connects Claude to Mintlify's published docs for real-time reference. The lookup is there for a specific condition: it serves if the built-in knowledge is ever insufficient to complete a task. Should one of the advocate's requests go beyond what is built in, Claude has Mintlify's published documentation available to consult.